To log each access change, a developer at a solar installer wants to store what Claude could reach from Slack before and after an edit. He is sketching two parsers, one for reads and one for writes.

One parser is enough. In the Claude Tag API (beta, Claude Enterprise organizations only), a Bundle gives Claude GitHub access wherever it is attached in Slack, and both retrieving and updating a Bundle's repositories return the same shape:

```json
{
  "type": "bundle_repositories",
  "bundle_id": "capp_011CZkZjLP1cWxj5EtMmdgbq",
  "repositories": ["acme-labs/*", "acme/api"],
  "read_only_repositories": ["acme/docs"]
}
```

The `type` is `bundle_repositories`, and `bundle_id` identifies the Bundle. The field plainly called `repositories` holds only the write access list, not everything. The read-only list is in `read_only_repositories`. In this example, Claude can write to `acme/api` and to what `acme-labs/*` covers, and it can read `acme/docs`.